Professionals, academics and creative writers who want to improve what they write and make the process more streamlined are the audience for Lex, a writing platform whose AI assistance comes from Claude. In Anthropic's case study, the company behind the tool appears with this profile: industry, entertainment; company size, small; location, North America; product, Claude Platform.